When a codebase has changed and its CLAUDE.md files may no longer match it, the files can be audited against the code as it currently stands. This kind of check is meant as periodic maintenance, prompted by codebase changes, and its goal is keeping CLAUDE.md aligned with the code. In Anthropic's CLAUDE.md Management Plugin, part of the `claude-plugins-official` repository, the tool that does this is the `claude-md-improver` skill.